**I'm new to the Claude Agent SDK and was browsing Anthropic's claude-cookbooks repo. What sort of background does the example Chief of Staff agent get about its company, and how is it laid out?**

The Chief of Staff agent gets its business context from its CLAUDE.md file, which is organized under twelve headed sections: company overview, financial snapshot, team structure, key metrics, current priorities, compensation benchmarks, board composition, competitive landscape, recent decisions, upcoming decisions, risk factors and available scripts. The business sections hold sample data about TechStart Inc, a made-up company, so their numbers and names are illustrations only. The last heading, available scripts, differs from the others because it describes a tool that the agent can run.